An engineering manager has watched her team produce impressive AI-written demos, none of which she would put in front of customers. She is drafting goals for next quarter and suspects that "try AI for coding" is the wrong one.

Twilio's Michael Carpenter framed the problem differently when he began the Feature Factory, his development system built with Claude Code. He told Anthropic that he did not start by asking whether AI can help, because "Everyone knows AI can help write code." His question was: "how do you structure AI collaboration to produce work you'd actually ship?"

Carpenter defined shippable in concrete terms. Prototypes did not count. The target was production-ready serverless functions with test coverage, error handling and documentation, a list the manager could adapt as her own acceptance criteria.